Jay Martin, Marketing and Communications Manager at Montgomery County Food Bank in Texas, was an early adopter of Claude at the organization. In Anthropic's customer case study he described the effect on a small staff this way: "If you want your team of five to feel like a team of 15, use Claude. It allows more focused and precise work."